Five steps take a TypeScript application from Google-operated Vertex AI to Claude Models on Google Cloud (Anthropic managed), once the team has checked its data-location needs (no equivalent exists for regional or multi-region Vertex AI endpoints). Complete the first-time setup. Grant the calling identity `roles/claude.user`. Replace the client. Set the project and the workspace ID, through `project` and `workspaceId` or environment variables. Rewrite any older model ID of the form `<model>@<date>` as `<model>-<date>`. The replacement client, which is in beta, is `AnthropicGoogleCloud`:

```typescript
import { AnthropicGoogleCloud } from "@anthropic-ai/google-cloud-sdk";

const client = new AnthropicGoogleCloud();
```